On a build server, an operations engineer named Fatima notices that old transcript files disappear from disk after a while. She concludes that the copies in the team's Postgres database are being cleaned up too, until a query returns rows for conversations whose files are long gone.

Two separate mechanisms are involved. Local-disk transcripts under `CLAUDE_CONFIG_DIR` are swept by the CLI according to its `cleanupPeriodDays` setting. That sweep runs independently of the database. The rows are written by `PostgresSessionStore`, the Postgres reference adapter for the Claude Agent SDK for Python, which never deletes rows on its own. Fatima uses `cleanupPeriodDays` for the local files. For the database she needs a scheduled `DELETE FROM claude_session_store WHERE mtime < $cutoff`, or a table partitioned by `mtime`.